**Which kind of disk backs `/workspace` in a Claude Managed Agents sandbox on Kubernetes? I never picked one and want to know what my sessions are using.**

If you left `sandbox.workspace.storageClassName` out of the `cma-sandboxes` settings file, each session's `/workspace` volume uses the cluster's default StorageClass. This command lists the classes and marks the default one `(default)`:

```sh
kubectl get storageclass
```

To use another class, put its name in `sandbox.workspace.storageClassName`. The volume is a `ReadWriteOnce` volume of 10 GiB by default, and a neighbouring setting, `sandbox.workspace.size`, controls its size. After any change to the chart's settings, run `cma-dispatcher preflight`, the install check, again.